`claude remote-control`, rerun in the directory where you stopped a Claude Code Remote Control server, serves that server's sessions again:

```
claude remote-control
```

Run it within 30 days of the stop, or within your `cleanupPeriodDays` setting when that period is shorter. For a directory where you first ran the server before Claude Code v2.1.323, the limit can still be about four hours. After the restart, some sessions may show as offline. Open each of them and send a message to reconnect it.